# Replacing a hand-written HTTP client with the Python SDK: what changes for usage reports

A script that calls the Usage and Cost Analytics API (beta) directly carries chores that the Anthropic Python SDK takes over. The hand-written version sends this on every request:

```http
GET /v1/organizations/analytics/usage
anthropic-beta: analytics-usage-cost-2026-08-24
anthropic-version: <version>
x-api-key: <key>
User-Agent: YourApp/1.0.0 (https://yourapp.com)
```

With an access token, `authorization: Bearer <token>` takes the place of the `x-api-key` line.

**Delete the two version headers.** The SDK adds `anthropic-beta` and `anthropic-version` itself, and so does the `ant` CLI.

**Delete the envelope handling.** A raw response wraps its rows in an object with four fields: `data` holds the rows, `has_more` is a boolean, `next_page` is a token such as `page_V2mQ4dkt9HcbX3pLr...`, and `data_refreshed_at` is a timestamp. With the SDK, the code iterates over rows directly:

```python
import anthropic

client = anthropic.Anthropic()

rows = client.beta.organization.analytics.usage.list(
    starting_at="2026-09-01T00:00:00Z",
    ending_at="2026-09-08T00:00:00Z",
    time_bucket_width="1d",
    group_by=["model"],
    limit=10,
)

for row in rows:
    print(f"{row.starting_at} {row.group.model}: {row.usage.total_tokens}")
```

**Recheck anything that relied on a single page.** If the old script made one request and stopped, it saw one page of rows. The loop above reads all of them, because `limit=10` is the page size and the SDK requests further pages while you iterate. The `ant` CLI behaves the same way.

**Keep the row logic.** A row still has `starting_at`, `ending_at`, `usage` and `group`. Dimensions outside the grouping, such as `workspace_id`, `api_key_id` and `actor` in this model-grouped query, are `null`.

**Keep identifying the integration.** A User-Agent that names your application is recommended for integrations, since it helps Anthropic understand usage patterns.